**An errored result and a worry about charges**

The back end of a freight logistics tool reuses one request builder everywhere. Last night it queued shipment notes for classification through Message Batches, and the builder marked a carrier's requests so that the carrier's own Claude organization would pay. Those results came back as failures, and the developer wonders who was charged.

Nobody was. Linked billing, the beta Claude Platform OAuth feature that lets an app bill Claude usage to a customer's linked organization, can't bill a customer from a message batch. A batch request that is marked for the customer is refused: its result is `errored` with an `invalid_request_error`, and neither the carrier nor the logistics company is billed for it.

To get the notes classified in a batch, the developer sends them again with `bill_to` set to `self` or without `billing_policy`. The logistics company then pays.